**What replaces webhooks for finding calls**

A webhook for a tool call might never arrive in a Claude Managed Agents (beta) session with async tools, because the session stays `running` while the agent's other work continues. A client that waits for webhooks to discover calls has two alternatives. It can keep an event stream open, or it can also list the events of sessions whose status is `running`.